**Only the client constructor changes**

Message requests in the Anthropic Python SDK look the same whether or not the client authenticates through Okta Workload Identity Federation. The federation details all sit where the client is built. Given a developer-written function `fetch_okta_token` that returns an Okta access token as a string, the program below sends a prompt to `claude-opus-5-6` and prints the first text block.

```python
import os
import anthropic
from anthropic import WorkloadIdentityCredentials

client = anthropic.Anthropic(
    credentials=WorkloadIdentityCredentials(
        identity_token_provider=fetch_okta_token,
        federation_rule_id=os.environ["ANTHROPIC_FEDERATION_RULE_ID"],
        organization_id=os.environ["ANTHROPIC_ORGANIZATION_ID"],
        service_account_id=os.environ["ANTHROPIC_SERVICE_ACCOUNT_ID"],
        workspace_id=os.environ.get("ANTHROPIC_WORKSPACE_ID"),
    ),
)

message = client.messages.create(
    model="claude-opus-5-6",
    max_tokens=1024,
    messages=[{"role": "user", "content": "Summarize today's build status"}],
)
print(next(block.text for block in message.content if block.type == "text"))
```

The class that bundles the token function with the rule, organization, service account and workspace IDs is `WorkloadIdentityCredentials`.